"Agents" is the last topic module of the Claude Academy course "Claude with Amazon Bedrock", placed just before the final assessment. Its lessons are Claude Code in action, Enhancements with MCP servers (MCP is the Model Context Protocol), Parallelizing Claude Code, Automated debugging, Computer Use, How Computer Use works and Qualities of agents.